A business owner who has just closed a month needs four things in a single paragraph: revenue and margin, whichever gaps remain open, the 30-day forecast midpoint with its top risk, and the paths to the saved files. Claude is directed to end on exactly this one-paragraph recap by close-month, the month-end skill of the Small Business plugin that Anthropic publishes in anthropics/knowledge-work-plugins.